Charities looking for funders can have thousands of possible matches narrowed to the few worth pursuing, and they can reach the prospecting tools directly within Claude through an MCP connector. The platform behind this was created by a nonprofit executive who used Claude Sonnet to build it. Its name is Kindora, and Anthropic lists it among the founder stories in its Founder's Playbook.